A memory store is persistent, cross-session memory for an agent in Claude Managed Agents (beta). It becomes available to a session through the `memory_store` session resource, and it supports preconditions, versions and redaction. Calls to `client.beta.memory_stores.*` use the `agent-memory-2026-07-22` beta header, which the SDK sets automatically; sending `managed-agents-2026-04-01` alongside it on a memory store request returns a 400. Attaching a store to a session counts as a session call and still uses `managed-agents-2026-04-01`.